**A webhook handler that guesses what an ID means**

Noor runs a Sinatra endpoint that receives webhook events from Claude Platform. Her handler pulls `data.id` from every event and then works out from context whether the value refers to a session or to something else.

Named resource IDs remove that guesswork. Version 2.21.0 of the Anthropic Ruby SDK (2026-12-14) added IDs named after their resource, such as `session_id`, to webhook event data. The same release deprecated `data.id`.

For an event about a session, the change looks like this:

```
deprecated: data.id
use:        data.session_id
```

Noor upgrades to 2.21.0 or later and updates each branch of her handler to read the named field in the event data rather than the generic one. New handlers she writes skip `data.id` from the start, because it is deprecated.